**Text first, then a picture, in Python**

A marine biology postdoc keeps a Python tool open while sorting survey results. She wants to ask Claude a question in words and then hand over a chart in the same conversation, without starting again.

Streaming input in the Python Claude Agent SDK does this by keeping a session open. She opens a `ClaudeSDKClient` and passes each message to `client.query()`. What she passes depends on the message. A text message is a string. To attach an image, she passes an async generator that yields user message dicts.

```python
async with ClaudeSDKClient() as client:
    await client.query("Explain in two sentences what a transect is.")
    async for message in client.receive_response():
        print(message)

    await client.query(image_message())
    async for message in client.receive_response():
        print(message)
```

`image_message()` is her async generator. It yields a dict with `"type": "user"` and a `"message"` whose `"content"` lists a text block and an image block. `ClaudeSDKClient` is imported from `claude_agent_sdk`.